A school technology coordinator is testing a lesson-tiering workflow in two different setups and wants to understand why only one of them hands back Word files. Is that random, or is there a rule?

Anthropic's k12-lesson-differentiation skill, in the anthropics/k12-teacher-skills repository, has a rule for choosing how documents get made. Claude checks whether its artifact tool can create an artifact from a published type, and if it can, Claude looks at the tool's type list. It then takes the first case that applies. When Design is in the type list, Claude reads `rendering/claude-artifact.md`. When Design isn't listed, or no such tool exists, Claude reads `rendering/docx.md`, the Word path. Either way, the documents are made in the same turn and draw on the same `differentiation.json`, the file that fixes what each document carries.